A travel blogger's articles show up in search results, yet few people click them, and some newer pages never appear at all. He wants to know which numbers to check.

The SEO/organic search table in the `performance-report` skill, from the marketing plugin in Anthropic's knowledge-work-plugins repository, covers both symptoms. Organic CTR (click-through rate) is clicks / impressions in search results and shows title and meta description effectiveness. Pages indexed is the number of pages in the search index and shows crawlability and site health.

The table lists seven more metrics for a fuller picture: organic sessions, keyword rankings, domain authority (a third-party authority score), backlinks, page load speed (defined as time to interactive), organic conversion rate (organic conversions / organic sessions) and top entry pages, which are the most-visited pages from organic search.